A developer configuring Zoom Virtual Agent needs settings for two separate jobs: running the web embed, and automating the knowledge base through the API. Those two jobs give the headings "Web Embed Runtime" and "Knowledge Base API Automation" in the environment-variables reference of the virtual-agent skill. This skill is part of the partner-built Zoom plugin for Claude, found under `partner-built/zoom-plugin` in the anthropics/knowledge-work-plugins repository on GitHub.